**Q: Zoom Video SDK for Linux: is `domain` optional in the init params? I was going to leave it unset.**

A: No, it is required. In the C++ Zoom Video SDK for Linux, the `domain` field of `ZoomVideoSDKInitParams` is marked required, with the value `"https://zoom.us"`. The struct also has two logging fields, `enableLog` and `logFilePrefix`, a bool `enableIndirectRawdata` for indirect raw data access, and `extendParams`, a pointer to a `ZoomVideoSDKExtendParams` struct. That extended struct includes `speakerTestFilePath`. The relevant declarations are these:

```cpp
const zchar_t* domain;              // Required: "https://zoom.us"
bool enableLog;                      // Enable logging
const zchar_t* logFilePrefix;        // Log file prefix
bool enableIndirectRawdata;          // Indirect raw data access
ZoomVideoSDKExtendParams* extendParams; // Extended parameters
```